Arm 3 closes the three-arm protocol, the A/B/C eval experiment for Claude API preserved-thinking migrations. It evaluates the harness once the migration fixes are in, meaning the changes aimed at edits to earlier turns that invalidate `thinking` blocks on models with preserved thinking, such as Sonnet 5.5+ or Claude Fable 5.1. The run again has `drop_block` set, the behavior that drops invalidated reasoning instead of failing the request, exactly as the unfixed Arm 2 run did, and it uses the same frozen inputs.